To find the output of a Claude Security plugin scan, look in the folder you launched Claude Code from, where a timestamped directory holds the results. While the scan is still going, a terminal session gives you two ways to watch it. Entering `/workflows` lets you track the stages, and a live map of your code appears at the start without any setup. That map belongs to the plugin's live view, which is enabled by default.